**The status says something unexpected**

After clicking **Verify** in Anthropic's Verification Portal, a developer at a laundry-delivery startup sees an error for the AWS account being linked. A teammate suggests changing permissions on the `AnthropicVerification` role until something works.

Guessing is a poor approach, because verification checks for exactly the setup that the portal showed. A successful link is easy to recognize: the portal says that the account is linked, **Done** opens the account's page, and the status there reads **Linked**.

For any other status or an error, go to the Linked cloud accounts troubleshooting page at https://platform.claude.com/docs/en/manage-claude/linked-cloud-accounts/troubleshooting. It matches what you see in the portal to its fix. The same check applies to Google Cloud projects and Azure subscriptions.